`computer_toolset_20260801` and `browser_toolset_20260801` have overhead figures, about 4,500 and about 6,600 input tokens with default members, that leave out any other tools in the request. Bash or text editor tools used alongside Claude's computer use bring their own token costs. With browser use, the same holds for the computer use tool, the bash tool, the text editor tool and any tools you define yourself.